**Is there anything ready-made for finance work in Cowork, or do I have to build my own workflows?**

A ready-made set exists. Anthropic's financial services plugins are a group of open-source plugins that give Cowork specialized capabilities for finance teams. The workflows they target include financial modeling, equity research, investment banking, and private equity. Cowork is the mode you open from the Cowork tab in the Claude Desktop app, and the plugins extend what Claude can do there. They aren't limited to Cowork, either: the same plugins also work in Claude Code. Whichever tool you use, have a qualified professional review any AI-generated financial analysis before it feeds into a decision.